**I'm new to deploying Claude Desktop on third-party (3P). Can it work without reaching `downloads.claude.ai` at all?**

Yes, with the offline installer variant. The standard installer needs `downloads.claude.ai` at session start for the VM workspace bundle and Claude CLI binary, but devices with the offline installer don't. Your inference provider is then the only required egress.

This holds when all six Anthropic connections are turned off (crash reporting, product analytics, non-essential services, auto-updates, the model catalog, and the Web Fetch domain check) and the device uses neither the Enterprise Admin Console nor optional features like SSH remote sessions. If that provider is Microsoft Foundry, the Claude API, Claude Platform on AWS, or Claude Models on Google Cloud (Anthropic managed), conversations still reach Anthropic-operated infrastructure.